A cycling tour company already pulls route files out of its conversational Claude sessions. It is now adding graded jobs that produce a full route book, and the sprint plan includes a ticket titled "build download path for graded results."

The ticket can be closed. In Claude Managed Agents (beta), those graded jobs are outcomes (goals with a rubric, sent as `user.define_outcome`), and outcomes have no delivery channel of their own. Their artifacts travel by the same session-outputs mechanism as any other session's files. The agent writes to `/mnt/session/outputs/`, and once the session is idle the client fetches through the Files API with `scope_id=session.id`.

The same conditions carry over. `files.list` needs the `managed-agents-2026-04-01` header for `scope_id`, and self-hosted sandboxes have no `/mnt/session/outputs/` directory. The company's existing download code can simply be given the ID of the session that ran the outcome.